**Q: I administer a Claude apps gateway. Am I right that Claude Code 2.1.332 swapped Sonnet 4.5 for Sonnet 5.5 in the built-in list?**

Yes. Claude Code 2.1.332 changed the Claude apps gateway's built-in model list so that Sonnet 5.5 replaced Sonnet 4.5 as its second model. The change also affects which model Claude Desktop opens with: where a policy allows no Opus 4.6, Claude Desktop starts on Sonnet 5.5. If your gateway policy leaves out Opus 4.6, Sonnet 5.5 is the starting model that this release gave Desktop users.